**Delete, then redact: cleaning up a memory nobody needs**

Sometimes the memory holding a leaked secret has no other value. In a Claude Managed Agents memory store (beta), deleting it is only half the job, since its versions (snapshots of each change) outlive the memory. The deletion does lift one restriction: a live memory's current head is protected from redaction, and a deleted memory is no longer live. Writing a new version over the old text is the other way around that restriction. The final step in Python is `memory_versions.redact`:

```python
client.beta.memory_stores.memories.delete(
    mem.id,
    memory_store_id=store.id,
)
client.beta.memory_stores.memory_versions.redact(
    version_id,
    memory_store_id=store.id,
)
```